**Finding the agent toolset's default settings in Terraform**

Someone inspecting the default configuration of the `agent_toolset_20260401` toolset on a Claude Managed Agents agent will find two read-only values. One is the permission policy for tool execution, `permission_policy`, and the other is the Boolean `enabled`. The Anthropic Terraform provider, which is beta pre-release software, reports both through its `anthropic_beta_agent` data source, in the block named `default_config`:

```
tools.agent_toolset_20260401.default_config
```